Priya's architecture studio has grown, and her personal Claude account is about to be migrated into the studio's new Team organization. Over the past months she uploaded several workflows of her own, including one for drafting site reports, and she assumes they will travel with her.

They won't. These are custom skills, the specialized workflows a person creates or uploads for Claude, and they don't move when a personal account migrates to a Team or Enterprise organization. Priya should download any she wants to keep before she migrates:

1. Go to Customize > Skills.
2. Click the skill in the list to view its details.
3. Click the "..." button next to the toggle and select "Download."

This saves a copy of a custom skill she created or uploaded.